**`terraform apply` refused by Google Cloud: fixes by symptom**

`terraform apply` creates the Google Cloud bucket, key, roles, and grants for Claude's customer-owned storage, part of Enterprise Frontier Safeguards (beta). When Google Cloud refuses part of it, fix the cause and apply again.

| Refusal | Fix |
| --- | --- |
| A new project refuses a grant or the bucket | Wait 10 minutes |
| A grant to an Anthropic account or to Cloud Storage | Allow the accounts |
| An organization policy refuses the key or bucket | Check your other policies |

If a failure has no documented fix, repeat the apply with unchanged values from the same folder.